**My understanding is that if I mark a demand letter as standalone, the litigation-legal plugin leaves my matter portfolio alone. Is that right?**

Yes. In Anthropic's claude-for-legal litigation-legal plugin, the `demand-received` skill triages inbound demand letters, and standalone is one of the four routes in its Step 7 (Hand off). A standalone demand causes no portfolio change. It simply stays in the inbound folder:

```
~/.claude/plugins/config/claude-for-legal/litigation-legal/inbound/
```

That folder is where the skill has already written the triage, at `inbound/[slug]/triage.md`, and copied or linked the incoming letter. The other three routes are creating a matter, counter-responding with an outbound demand, and linking to an existing matter.